**I'm new to calling Claude from Ruby. What exception should I rescue when a call takes too long, and do I have to write my own retry for it?**

Rescue `Anthropic::Errors::APITimeoutError`, which the Anthropic Ruby SDK raises when a request times out. It is a subclass of `Anthropic::Errors::APIConnectionError`, and its `cause` holds the underlying exception.

You don't need a retry loop for the basic case, because the SDK retries timed-out requests by default, up to two times (three attempts in all). The `max_retries` option changes or disables that behavior.

```ruby
anthropic = Anthropic::Client.new
begin
  anthropic.messages.create(
    max_tokens: 1024,
    messages: [{role: "user", content: "Hello, Claude"}],
    model: :"claude-opus-5-6"
  )
rescue Anthropic::Errors::APITimeoutError => e
  puts(e.cause)
end
```